A question can appear while someone is recording their organization's standing on a security control in claude.ai, because the Security posture page is able to ask one at that step. The person's written reply, once saved with the attestation, is stored by Anthropic apart from details like the value (Completed, Accepted risk, or Failed) and the date. That saved reply is what Security posture calls the attestation's comment.